**Q: How much work was it for Kodif to get Claude running in Amazon Bedrock, and what does Bedrock add?**

Kodif, a customer support automation platform, found the implementation straightforward, and it required minimal engineering resources. CEO Chyngyz Dzhumanazarov said, "It's just as easy as hitting the API." Anthropic's case study on Kodif credits Amazon Bedrock with two further benefits. The security and reliability of Claude in Bedrock proved essential for serving Kodif's clients in industries where data protection is paramount. Bedrock's infrastructure also lets Kodif rapidly test and implement new Claude models as they are released.